**Denied apps (computer use setting)**

**Denied apps** is an option in the **Computer use** section of Claude Desktop's settings, the same section where computer use is turned on. Computer use lets Claude operate apps on screen and normally prompts the first time it needs an app. An app added to **Denied apps** is rejected with no prompt, and Claude can't interact with it directly. The block has a limit: actions that Claude takes in an allowed app may still affect the denied app indirectly.